**The Five Parts of an Interview Guide in the job-post-builder Skill**

Anthropic's small-business plugin, kept in the GitHub repository anthropics/knowledge-work-plugins, includes a skill called job-post-builder. One of its reference files, `interview-guide-structure.md`, explains how to build an interview guide and a scoring rubric. The reference holds that a good guide does three things: it reduces bias, it improves consistency, and it makes debrief conversations sharper, because every interviewer evaluated the same things in the same way.

The recommended document has five sections, in this order:

1. Role Summary
2. Interview Stage Map
3. Competency Question Bank
4. Scoring Rubric
5. Debrief Guide

The Role Summary is a single paragraph. It reminds interviewers what the company is hiring for and why, and it names the stage of the process that the guide covers, such as a phone screen or a full loop.

Next comes the Interview Stage Map, a simple table that shows who interviews the candidate at each stage and which competency that stage assesses. The table keeps interviewers from asking the same questions, and it lets them compare notes on different dimensions of the candidate.

The Competency Question Bank supplies the questions themselves. Each competency appears under its own name, followed by a one-sentence description labeled "What we're evaluating" that says what good looks like. Below that description sit 4–6 behavioral questions and 2–3 follow-up probes, which are short prompts that an interviewer uses to go deeper into an answer.

The last two sections cover evaluation. The Scoring Rubric defines what the scores mean, and the Debrief Guide is a short set of instructions for running the post-interview debrief.